An IT administrator at a travel company, Tomasz, is asked to review a request from the customer service staff. They want to work on their help desk tickets from inside Claude. His first question is whose login and whose access rights such a connection would use.

The plugin in question is Zendesk MCP Bridge, which brings live Zendesk Support workflows into Claude. According to its Claude marketplace listing, users work with their existing Zendesk account and permissions. That is the basis for each activity the listing describes, including prioritizing assigned tickets, investigating conversations, drafting replies for approval and making controlled ticket updates.

Tomasz can therefore tell the staff that the plugin works through the Zendesk account each agent has today, with the permissions attached to it. He also notes the condition for use, which is enrollment in the Zendesk Bridge Open EAP.